**Q: I thought a "session" in the Claude Agent SDK was just whatever the running program holds in memory. Is the conversation gone once the program stops?**

A session is written to disk. In the Python Claude Agent SDK, a session means one conversation, made up of the prompt history, the tool calls and their results. The SDK saves that record so you can continue the conversation later with `resume=`. A session is therefore different from a process, which is one running Python interpreter with the SDK loaded. When you host the agent in a container, you still have to persist the session transcripts yourself or through your host, so that a restart doesn't lose the conversation.